Olga leads a small team that automates data entry for a furniture wholesaler. She wants to know whether settings for hovering can be kept apart from settings for the other mouse actions, and which type names to look for. In the Claude API's beta Messages reference, individual mouse actions in the computer toolset each have their own object for config overrides. `BetaComputerMouseMoveConfig` holds the overrides for `mouse_move`, the hover action she cares about. `BetaComputerLeftMouseDownConfig` belongs to `left_mouse_down`, and `BetaComputerLeftMouseUpConfig` belongs to `left_mouse_up`. `BetaComputerMiddleClickConfig` is for `middle_click`, while `BetaComputerRightClickConfig` is for `right_click`. The five names follow one pattern: `BetaComputer`, then the action name in capitalized words, then `Config`. Olga notes that these are distinct from the `Input` types, such as `BetaComputerMouseMoveInput`, which describe the `input` of a tool-use block.